**Q: `claude_desktop_extensions_blocked` entry, `previous_value` is null. Were extensions blocked before or not?**

That option was not blocking them. In the Compliance API activity feed (`GET /v1/compliance/activities`), the update type `claude_desktop_extensions_blocked` (object name `ClaudeDesktopExtensionsBlocked`) tracks the Claude Desktop option "Block all desktop extensions", which blocks every desktop extension, even those on the organization's desktop extension allowlist. A `previous_value` of true means the option was chosen immediately before the change. False and null both mean it was not chosen, so treat them alike. This entry in the `updates` array of a `ClaudeOrganizationSettingsUpdated` activity shows the block being turned on:

```json
{
  "type": "claude_desktop_extensions_blocked",
  "current_value": true,
  "previous_value": null
}
```